**Header or body? I need to tag each Claude request with the customer it's for in our Bedrock ZDR account.**

It goes in the body. On Amazon Bedrock, when you send a request on behalf of an eligible end customer to the AWS account that has zero data retention (ZDR), put that customer's user profile ID in the request body. The ID is what identifies the end customer behind the request, so each customer's requests carry their own.

Timing matters too. Start sending this traffic only after your Anthropic account team confirms that ZDR is on. Requests for end customers who aren't eligible, along with your company's own usage, belong in a different AWS account that you haven't opted in.